Two colleagues at a research lab found a Bash snippet that turns a repository name into a link at the bottom of Claude Code. Aiko writes her scripts in Python and Dmitri writes his in Node.js, and neither is sure how to spell the Bash snippet's `\e` and `\a` characters in their own language.

The Claude Code status line displays whatever the configured script prints, and links in it are made with OSC 8 escape codes. Only the notation changes between languages. Python uses `\033` and `\a`:

```python
link = f"\033]8;;{remote}\a{repo_name}\033]8;;\a"
print(f"[{model}] 🔗 {link}")
```

Node.js uses `\x1b` and `\x07`:

```javascript
const link = `\x1b]8;;${remote}\x07${repoName}\x1b]8;;\x07`;
console.log(`[${model}] 🔗 ${link}`);
```

In both versions `remote` is the HTTPS address and the repository name is the visible text. Holding Cmd (macOS) or Ctrl (Windows/Linux) and clicking opens it in the browser.